A runbook is being drafted at an esports tournament organizer for retiring the old bracket add-on from Claude in Slack. A pipeline pushes the approved add-on lists on every merge, and the author is unsure what comes first.

The pipeline comes first. Taking the plugin's ID out of every list that the pipeline sends keeps it from being added back. The author then turns to the Claude Tag Bundles, which give Claude tools in Slack and load plugins into its sessions. With the Claude Tag API, a beta for Claude Enterprise organizations, the next steps are:

1. List the Bundles and read each one's plugins, noting which hold the plugin.
2. Update each of those with a freshly read list that leaves the ID out.

Bundles that the API refuses, and attachments outside Bundles, are finished in claude.ai. A session that's already running might keep the plugin.